**`key_hash` is a selector derived from key bytes alone**

The `key_hash` of a verifier key in the Access Transparency transparency log (beta, Compliance API) pairs that key with a checkpoint's signature line. It does not serve as the key's identity. Its value is the first 4 bytes of `fingerprint`, the SHA-256 over the DER `SubjectPublicKeyInfo`, following the ECDSA note-verifier rule. The base signed-note format defines a name-dependent key ID for Ed25519 keys, but `key_hash` is not that ID, so the log's origin string has no effect on it.